**Tracing a message back to a customer under EFS**

*I planned to look up which customer sent a given message by its user profile ID. We use one EFS profile for the whole app, though. Will that lookup work?*

It won't. When one Enterprise Frontier Safeguards (EFS) user profile covers your whole application on Claude Platform, every request sends the same ID in the `anthropic-user-profile-id` header, so the profile can't tell your customers apart.

Build the mapping yourself: with each message ID, log the ID that you use for that customer in your own system. Then, given a message ID later, your logs show which customer it belongs to.